**I added `cache_control` to my Claude request and it returned fine. How can I tell whether prompt caching is really being hit?**

Look at the `usage` object in the Claude Messages API response. Two fields there are how you verify hits: `usage.cache_creation_input_tokens` covers input tokens for cache creation, and `usage.cache_read_input_tokens` covers input tokens read from the cache. When working with curl, capture the JSON response in a shell variable, called `response` here, and extract both values with `jq`:

```bash
echo "$response" | jq -r '.usage.cache_creation_input_tokens'
echo "$response" | jq -r '.usage.cache_read_input_tokens'
```

Stick with `jq` for this instead of `grep` or `sed`. JSON strings can contain any character, and regex parsing breaks on quotes, escapes or multi-line content.